During a remote coding bootcamp, a pair of students gets stuck in their small group and calls for the instructor. Diego builds the instructor's Windows app and needs it to notice the call and let the instructor either drop in or pass.

In the Zoom Windows Meeting SDK, a breakout room admin receives such requests by implementing the `IBOAdminEvent` listener. Its `onHelpRequestReceived(strUserID)` callback delivers the ID of the user asking. From there, the Admin interface `IBOAdmin` offers two responses: `JoinBOByUserRequest(strUserID)` joins that user's room, and `IgnoreUserHelpRequest(strUserID)` dismisses the request. The Zoom plugin's example joins and leaves the other option commented out, with `m_admin` holding the stored `IBOAdmin` pointer.

```cpp
void onHelpRequestReceived(const zchar_t* strUserID) override {
    // Option 1: Join their room to help
    m_admin->JoinBOByUserRequest(strUserID);

    // Option 2: Ignore the request
    // m_admin->IgnoreUserHelpRequest(strUserID);
}
```